A property-management firm is writing a team cheat sheet for its tenant-message assistant. Some scripts call Claude, others manage the organization, and nobody agrees on when a request has to say which workspace it is for.

The `anthropic-workspace-id` header names the workspace, and the scope of the Developer API key (the secret sent with each request) decides whether it is needed:

* **Key scoped to the organization:** it works in several workspaces, so each Claude API request must include the header.
* **Key scoped to one workspace:** the header is optional. If a script sends it, the value must be the key's own workspace.

The management scripts follow a separate rule. Requests to the Admin API, which manages an organization, refuse `anthropic-workspace-id`, so those scripts leave it out.